A conference attendee's registration PDF has a box to tick for the evening dinner and a set of round buttons for picking one session track. He is curious how Claude fills items that take no typed text. The `/pdf-viewer:fill-form` command, from the PDF Viewer plugin in Anthropic's knowledge-work-plugins repository, states that checkbox and radio values are `true`/`false` or the option string, meaning the text of the choice itself.

These values go into the `fill_form` action of the `interact` tool, in the same list as text fields:

```
fields: [{name, value}, ...]
```

For the dinner checkbox, the value can be `true` to tick it or `false` to leave it clear. For the session track, the value can be the option string of the track he chooses.